**Why would I bring the old stack back up to rerun `keep-names.sh`? I'm upgrading self-hosted Claude Managed Agents on Docker Compose.**

The script records your database and volume names in `.env` by reading the old containers. In a terminal set up as for preparing the new release, go to the old Compose directory and run these, using the new Compose directory's full path:

```bash
docker compose up -d
sh "<new-directory>/keep-names.sh" && cp .env "<new-directory>/"
```

If the script failed or didn't run the first time, also run `cp compose.config.yaml "<new-directory>/"`. Redo your edits for the new release in every file you overwrote. Then start the new release from the old Compose directory, a step that stops the old stack first.